**Can I send `page=2` to get the second batch of RBAC group members?**

That isn't how `page` works on this endpoint. For List RBAC Group Members in the Claude API, `page` is an optional string query parameter that takes a token, not a page number. Copy the `next_page` value from the previous response and send it as `page` on the next request:

```bash
curl "https://api.anthropic.com/v1/organizations/rbac_groups/$RBAC_GROUP_ID/members?page=eyJjdXJzb3IiOiAicmJhY19ncm91cF8wMSJ9" \
    -H 'anthropic-version: 2026-10-21' \
    -H "Authorization: Bearer $ANTHROPIC_API_KEY"
```

Your first request has no earlier response to copy from, so you leave `page` out. The token shown above is a sample value; use the one your own response returns. This endpoint is available to Claude Enterprise organizations only.